Priyanka, a backend developer at a logistics firm, has been asked to build on Claude through Amazon Bedrock. So far she has pieced things together from scattered forum posts and wants one ordered path through the material.

Claude Academy, at academy.claude.com, offers a course for this called "Claude with Amazon Bedrock". After a course introduction with an overview of Claude models, its modules run in this order: working with the API, prompt evaluations, prompt engineering, tool use, Retrieval Augmented Generation, features of Claude, Model Context Protocol and agents. Priyanka can begin with the API module, whose first lessons are "Accessing the API" and "Making a request", and continue through to the agents module near the end. The course title names Amazon Bedrock, the platform her team uses.